**Comparison: where the status check and the unlink endpoint diverge**

Linked billing, in the Claude Platform OAuth Beta Service, has two Claude API calls that address the same user profile. The status check (`GET /v1/user_profiles/{id}`) reads whether the customer is linked, and the unlink endpoint (`POST /v1/user_profiles/{id}/unlink`) ends your app's connections on that profile. A shared error handler is tempting, but it fits only some cases.

On identity they agree. Each expects your app's operator service account, and each answers `403` to a token of that account that is limited to one session.

A forgotten beta header splits them. The status check reports it as `400`. The unlink endpoint, whose header value is `user-profiles-search-2026-08-30`, reports it as `404`. Since `404` on either call also means the user profile doesn't exist, a `404` from an unlink has two possible causes, and the header is worth checking before you conclude that the profile is gone.

They differ again on `503`. For the status check, retry with backoff. For the unlink, the request might have ended only part of the connections, so the cleanup is one revocation request per `connection_id` stored before the failure. Those requests end what remains and spare a connection the customer created afterward. A repeated unlink within a day also works but would end that newer connection too.

Reading a customer's status has one further rule, about values your code doesn't expect. A `connection_status` of `null`, or one whose `type` you don't recognize, should be treated as unknown. An unrecognized `last_revoked_reason.type` should be handled as `other`.